A client that wants possible values for an argument, such as completions matching `py`, asks the server for them in the Model Context Protocol (MCP), version 2026-07-28. The JSON-RPC message must contain `jsonrpc: "2.0"`, an `id` (a `RequestId`), a `params` object typed `CompleteRequestParams`, and the method name `completion/complete`. The whole message is a `CompleteRequest`.

```json
{
  "jsonrpc": "2.0",
  "id": "completion-example",
  "method": "completion/complete",
  "params": {
    "_meta": {
      "io.modelcontextprotocol/protocolVersion": "2026-07-28",
      "io.modelcontextprotocol/clientInfo": { "name": "ExampleClient", "version": "1.0.0" },
      "io.modelcontextprotocol/clientCapabilities": {}
    },
    "ref": { "type": "ref/prompt", "name": "code_review" },
    "argument": { "name": "language", "value": "py" }
  }
}
```